**Q: How does Claude know that an Agent Skill exists? My plan was to paste each Skill's whole `SKILL.md` into my prompt and tell it which one to run.**

A: The Claude API handles discovery for you. When a Messages API request to a supported model such as `claude-opus-5-6` lists Skills in its `container` parameter, the model receives each Skill's metadata, its name and description, in the system prompt. It then loads and uses a Skill automatically when that Skill is relevant to the request. The full instructions are loaded only when they are needed, not up front.

So skip the pasting: list the Skills in `container`, include the code execution tool that Skills require, and describe the task. Leave out Skills that the task won't use, because unused Skills affect performance.